Console administration on Claude Platform on AWS replaces Admin API calls for some tasks, and two consoles take part:

| Task | Where it can be done |
| --- | --- |
| Create, update or archive a workspace | AWS Console, or Claude Console with the Admin role |
| Register and attach encryption keys | Claude Console |

For workspace changes, the Admin role is a condition in the Claude Console. The Admin API's workspace and external key routes remain available for those who prefer to make API calls.